**The stable release channel and model minimums in Claude Code**

The stable release channel limits how far an update takes Claude Code: you reach the newest stable release and go no further. That release can still be older than the minimum version a model needs, such as v2.1.284 for Sonnet 5.5. In that case the error `"thinking.type.enabled" is not supported for this model` survives the update. Move to the latest channel first, and then update.